**Worked Example: One Request Through the Claude Apps Gateway**

Suppose a company runs the Claude apps gateway, the self-hosted control plane for Claude Code that Anthropic introduced on June 29, 2026. In this example the company uses Okta for identity and Amazon Bedrock for inference. A developer signs in and sends a request.

*Identity.* The gateway is an OpenID Connect (OIDC) relying party, so it authenticates the developer against Okta. Google Workspace, Microsoft Entra ID, or any standards-compliant OIDC provider could fill the same role. The developer receives a short-lived session, and the laptop holds no long-lived secret.

*Policy.* At sign-in, the client receives the managed settings that administrators defined once on the server. The gateway enforces that policy on this request and on every other one. If administrators want to change the allowed models or the default settings, they make the change centrally.

*Routing.* The company's upstream credential is held by the gateway, which routes the inference to Amazon Bedrock. The Claude API and Google Cloud are the other possible destinations, and failover between providers is optional.

*Telemetry.* The Claude Code client stamps a usage metric for the request, as it does for every request. The gateway relays that metric over the OTLP protocol to a collector that the company configured and operates. The collector sits in the company's network and follows the company's retention schedule.